Usage counting for Claude's web search tool follows two rules. First, every search is a single use, whether it brings back one result or many. Second, a search that ends in an error is not billed. An errored search appears in the response as a `web_search_tool_result_error` object with a code such as `unavailable` or `query_too_long`. On the Claude API, billed searches cost $10 USD per 1,000, plus standard token costs for the content they generate.